An event planner is about to take two weeks off. She wants Claude's daily vendor digest to stop until she returns, needs one fresh copy today, and has an old weekly report that she no longer reads.

The **Scheduled tasks** page, opened by clicking "Scheduled" in Claude's left sidebar, covers all three. It lists every scheduled task she has created in Claude Cowork, and she can review upcoming and past runs there on any surface. She runs the digest on demand, pauses it, and deletes the old report. After the trip, she resumes the paused task.

Clicking into an individual task lets her manually edit its instructions, cadence, or approval mode (on the web and in Claude Desktop, if her account has modes to choose from).